**Questions and Answers: What Claude Enterprise In-App Surveys Collect and Where They Work**

**What is an in-app survey?**
It is a short card shown to members of a Claude Enterprise organization, asking how Claude is helping them. The feature is generally available.

**What do the surveys ask by default?**
Value is the theme of the default questions. Members may be asked what would break or slow down first if the team lost access tomorrow. They may also be asked to name the most valuable thing they have done with Claude recently.

**When can the answers be read?**
Responses appear as they arrive.

**Can the answers be taken out of Claude?**
Yes. Responses export as a CSV, meaning a comma-separated values file.

**Does the export identify the people who answered?**
It does, because the CSV comes with each person's email.

**Do surveys work with customer-managed encryption keys?**
They do. An organization that uses customer-managed encryption keys can now have in-app surveys enabled.

**Do surveys work with a HIPAA configuration?**
Not at present. Anthropic states that in-app surveys aren't currently available with a HIPAA configuration, which makes it different from the customer-managed encryption keys case.